**PHP `BetaRunnableTool` with unbuffered input: write checks, or drop the flag?**

*Small team, and nobody is excited about more validation code.*

Either choice is safe. `BetaRunnableTool` in the Claude PHP SDK wraps a run closure around a hand-written schema and passes `run` whatever was parsed. Once eager input streaming (`eager_input_streaming`) is on, the Claude API has not validated that input either. You can validate against the schema inside `run` before doing any work, or leave the setting off for that tool, so the server keeps buffering and validating each parameter. The setting is per tool, so you can decide case by case. The same two options apply to TypeScript `betaTool()`, which also passes along whatever was parsed, and to Java annotated classes, Go struct tags and Ruby `BaseTool`, which let a missing required field through.